**Add folder in HIPAA organizations**

**Add folder** is how members of a HIPAA organization use their own data in the virtual machine where Claude Science runs code on their Mac or Windows PC. They select **+** in the message box, then **Add folder**. It's needed because code in that virtual machine can't read files attached to the chat. Claude also can't add files from members' computers or SSH machines to the chat. Protected health information (PHI) must be kept out of Claude Science.